**Three commands in the Figma plugin for Claude Code, compared**

The Figma plugin for Claude Code offers three slash commands, and each one produces a different kind of result.

| Command | What it produces | What it works from |
|---|---|---|
| `/implement-design` | Code | Figma frames, using the project's design system |
| `/create-design-system-rules` | Custom guidelines | The team's development conventions |
| `/code-connect-components` | Mappings | Figma components and their codebase implementations |

Of the three, `/implement-design` is the one described as translating a design: it turns Figma frames into code using the design system the project has. The `/create-design-system-rules` command generates guidelines instead, and those guidelines encode how a team develops software. A related example prompt in the plugin's marketplace listing is "Create design system rules for my React project".

The `/code-connect-components` command establishes mappings between components in Figma and the implementations of those components in the codebase. The listing's related example prompt is "Connect my Button component to its Figma counterpart".

These commands sit alongside the plugin's listed key features. One feature, mapping Figma components to an existing codebase via Code Connect, covers the same task as `/code-connect-components`. The other three are extracting structured design data from Figma frames (specifically layout, typography and colors), fetching design variables and tokens, and capturing visual references for validation.